"Adaptive (always on)" is the thinking label on three current Claude models: Claude Fable 5.2, Claude Opus 5.6, and Claude Sonnet 5.6. Adaptive thinking means that the model decides how much to think, steered by the effort parameter. The fourth current model, Claude Haiku 5.5, is labeled just "Adaptive," without the always-on qualifier. The legacy Claude Opus 4.6 is labeled "Adaptive (extended deprecated)," where extended thinking is the manual `budget_tokens` mode of earlier models.